**Verifying approval rules for agents made in code or in the console**

Suppose one agent was created through the SDK and another through the Amazon Bedrock console, both in the Claude Managed Agents beta on Amazon Bedrock. You can't assume that the console agent uses the usual defaults, because the console sets its own values, so read it back. For the SDK agent, the create or update response already reports the policy for each toolset. The field to inspect is `default_config.permission_policy`, which C# and Go call `DefaultConfig.PermissionPolicy` and Java and PHP call `defaultConfig.permissionPolicy`.